Pass rate for a Claude-powered conference-schedule bot fell sharply in one round, and the developer starts drafting prompt fixes. Then the logs show that nine cases died on an expired credential and four more were rate-limited. None of them contains an answer from the model.

In the `/claude-api hillclimb` workflow, which improves an app round by round against a fixed eval, these belong in the harness/infra bucket. The tell is that the case errored before the model produced a scorable output, through an auth failure, a timeout, a rate limit or an environment setup problem. No prompt edit touches them. The fix goes into the harness, the code that runs the eval, and until it lands the errored cases are excluded from the score's denominator. With 60 cases and 13 errored, the score is computed over the remaining 47.